**Briefing in questions: the breakdown-diagnosis skill**

*What problem does it address?* The skill belongs to the Claude for Manufacturing plugin and concerns machines that have stopped. It argues that figuring out the fault, more than carrying out the repair, is usually the largest part of MTTR (mean time to repair). By its account a technician has five sources of evidence within reach and no time to put any of them together.

*What should someone say to use it?* Its description lists "diagnose this," "the machine is down," "what's wrong with this machine," "why does this keep failing," and "which machines are hurting us most."

*Does it produce more than a list of causes?* Yes. It drafts the change to the PM (preventive maintenance) interval that would keep the failure from recurring, and it emits a downtime record for the next production report. A batch mode looks across every asset and ranks the bad actors.

*Must the plant connect a system first?* No connector is required, and the skill says it runs usefully with neither sensor data nor a connector. Where a CMMS (computerized maintenance management system) is connected, it reads assets, maintenance history and PM plans from there; the worked example is Limble, added through custom-connector. Historian sensor exports, photos and manuals are read from Microsoft 365.

*What is Claude told to do first with inputs?* It locates the plant setup with this command, run from the task's own folder and never by using `cd` to enter the plugin:

```
python3 -I <this skill's folder>/../../shared/scripts/plant_setup.py find
```

Claude then carries out the `setup_page_first` step and reads the profile found at `profile_path`, along with any rate at `rates_path`.